**Q: What permission mode does a resumed SSH session start in? And does Auto mode protect me from whatever is in the old file?**

In Claude Desktop 6.28899.6 or later on Amazon Bedrock, a Claude Code session resumed with `/resume` from a Linux or macOS SSH host starts in the mode that the new session would have started in. There is one exception: Bypass permissions becomes Accept edits. You can change the mode afterward.

This means that the first message can run in Auto mode on a conversation that you haven't read. Auto mode is no guard against what the session file holds, so it doesn't give you the protection that you're asking about.